Grafana Assistant is a multi-agent assistant built by Grafana Labs, a medium-sized software company in North America. It is powered by Claude, which Grafana Labs uses through the Claude Platform. The assistant lets people work with observability data, such as the metrics and logs that teams use to monitor their systems, by holding a natural language conversation. Anthropic's customer case study on Grafana describes its users as teams across all experience levels, from CTOs to junior Site Reliability Engineers (SREs).